Owen is an Owner on a Team plan. His developers need the company's own Claude Console keys to work in Claude Code cloud sessions, but he doesn't want keys from any other organization accepted there. Console keys count as another organization's credential, and starting the week of December 14, 2026, some Claude API calls made with them fail in Anthropic-hosted sessions with **None** or **Limited** network access.

If the **Capabilities** page (**Organization settings > Capabilities** on Team and Enterprise) shows the **Trusted organizations for sandboxes** list, it fits his goal: it allows keys from only the organizations he names. The list reaches beyond Claude Code, also covering Cowork cloud sessions, Claude Tag, and code execution in Claude chats. Owen should add only organizations he trusts, because malicious code in a sandbox could send data to them. Scheduled task triggers stay blocked even for listed organizations.